Customize > Connectors in Claude is one place to disconnect an external service that was linked through a connector. The other place is the third-party service's own security settings. Either route revokes the access that Claude was granted to that service, and a user can revoke it at any time.